The outer loop in Anthropic's 4D Framework for AI Fluency is made of Delegation and Diligence. It covers two things: the decisions about what gets handed over and what stays yours, and the responsibilities you carry when the work goes into the world. As one of the Two Nested Loops, it runs around the work and encloses the inner loop of Description and Discernment.